**Where a skill usage date range stops**

A date range on `GET /v1/organizations/analytics/skills` in the Claude API (Claude Enterprise organizations, key with `read:analytics`) stops just before a cutoff day, which is not included. With no cutoff given, the range runs up to today; that default is fixed when the first page is served and stays the same for later pages. An explicit cutoff may be no later than today and no more than 366 days past `starting_date`. It is passed as `ending_date`, a UTC YYYY-MM-DD value that works only alongside `starting_date`.

```http
GET /v1/organizations/analytics/skills?starting_date=2026-01-01&ending_date=2026-02-01
```